# Design note: a detail view for Managed Agents memory stores on Amazon Bedrock

**Context.** Our internal console needs a page that shows one memory store. In the beta Managed Agents API on Amazon Bedrock, a `memory_store` is a named container that holds agent memories. A session gets a store through its `resources[]` array, so attaching a store belongs to the session screen and stays outside this page.

**Data.** The page shows what the Bedrock Retrieve a Memory Store endpoint returns. Anthropic's sample 200 response has eleven fields, which we group as follows.

| Group | Fields |
|---|---|
| Identity | `id`, `name`, `description`, `type` |
| Timestamps | `created_at`, `updated_at`, `archived_at` |
| Origin | `created_by` |
| Other | `backend`, `metadata`, `resource_arn` |

**Empty values.** The sample shows `archived_at` and `resource_arn` as `null` and `metadata` as `{}`. The page therefore has to render both a null value and an empty object cleanly.

**Nested objects.** In the sample, `backend` is `{"type": "managed"}` and the top-level `type` is `"memory_store"`. We display the two under separate labels so that readers do not confuse them.

**Creator.** The sample's `created_by` identifies an AWS IAM role:

```json
{
  "arn": "arn:aws:iam::111122223333:role/ExampleRole",
  "role_id": "AROAEXAMPLEID",
  "type": "role_actor"
}
```

When `created_by.type` is `"role_actor"`, the page prints the `arn` as the main line and the `role_id` beneath it.